**A slight pass-rate decline after reminding the executor**

Imagine upgrading an agent from a Haiku executor to an Opus executor while keeping the rest of the loop unchanged, including a user message that says the advisor has not been consulted yet. That leftover message should be removed. Anthropic measured a small drop in task pass rates when Opus models, acting as the executor that performs the task under Claude's beta advisor tool, received such a reminder. The reminder is known as the mid-conversation nudge, and the guidance for Opus executors is simply not to send it.